Suppose a prompt spells out eight steps for diagnosing a failing build. A plan like that is limited to the approach its author imagined, while Claude 4.6 and later models and Claude Haiku 4.5 frequently reason beyond what a person would have laid out. Replacing the steps with one broad request for careful thought often gives a better result. The technique is called preferring general instructions over prescriptive steps, and a typical wording is "think thoroughly."